The `agent` field in Anthropic's example Create Deployment request (Managed Agents beta, Claude API, `POST /v1/deployments`) is an object with an `id` and `"type": "agent"` but no version. The 200 response returns the same agent with a resolved version added.

Request:

```json
"agent": {"id": "agent_011CZkYpogX7uDKUyvBTophP", "type": "agent"}
```

Response:

```json
"agent": {"id": "agent_011CZkYpogX7uDKUyvBTophP", "type": "agent", "version": 1}
```